**Q: Topics in the Netflix and Claude Sonnet 4.5 webinar?**

The on-demand webinar "Scaling AI Agent Development at Netflix: Production Insights with Claude Sonnet 4.5" lists four topics. The first is Netflix's AI infrastructure strategy, meaning how the company prioritizes and scales internal AI capabilities across an organization of 3,000+ developers. Second come evaluation frameworks: how Netflix measures model performance and developer productivity, and how it drives continuous improvement. The third topic is Claude Sonnet 4.5's capabilities, which Anthropic describes as features enabling "unprecedented reliability and performance." Developer experience transformation is the fourth, summarized as "Moving beyond operational assistant bots."